**My understanding is that lists get merged when you update a Claude Managed Agents agent, so sending `"skills": []` is a harmless no-op. Correct?**

That request would remove every skill from the agent. The three array fields, `tools`, `mcp_servers` and `skills`, are never merged by `POST /v1/agents/{id}`. Each one follows these rules:

- Send an array, and it replaces the stored array wholesale.
- Send `[]` or `null`, and the field is emptied.
- Omit the field, and the stored array stays as it was.

So this body clears the skills while leaving `tools` and `mcp_servers` alone:

```json
{"skills": []}
```

The real no-op is leaving the key out. To add or drop a single entry, send the complete list you want the agent to end up with.